**Can my MCP app just auto-approve every request a server makes to the model? The prompts slow users down.**

That goes against the recommendation. For Sampling in the Model Context Protocol (MCP), the feature where servers request language model generations through the client, there SHOULD always be a human in the loop with the ability to deny requests, for trust, safety and security reasons. Applications SHOULD:

- offer UI that makes reviewing sampling requests easy and intuitive,
- let users view and edit prompts before they are sent,
- present generated responses for review before delivery.

Review therefore applies in both directions, to the prompt and to the response. Sampling itself is deprecated as of protocol version `2026-07-28`, and existing implementations SHOULD migrate to LLM provider APIs.